`WebhookConfig` sets up webhook delivery in the example Python client SDK of SEP-3415 (MCP Events Extension, non-normative guidance, created 2026-10-05). It is optional and global, is passed to `MCPClient` as `webhook`, and holds the callback `url`. The SDK generates a `whsec_` secret per subscription, unless `secret_provider=...` is passed to supply your own.

```python
client = MCPClient(
    server_url="...",
    webhook=WebhookConfig(
        url="https://proxy.example.com/hooks/client123",
    ),
)
```